**Halting generation at a chosen string**

A Claude API response with `stop_reason` `"end_turn"` means the model completed its turn naturally. A value of `"stop_sequence"` means generation was cut off by custom text the developer supplied, and the response's `stop_sequence` field shows which string triggered it. To make the model halt on particular text, list those strings in the `stop_sequences` request parameter, which beta Message Batch requests accept in `params`.